When should a Claude Enterprise Owner tell users which features changed, and when does the organization's Google Cloud KMS key begin protecting newly written data? Both follow a successful check of the customer-managed encryption key (CMEK), which can take up to 30 seconds after clicking **Add**. A failed attempt shows **The encryption key couldn't be added.** and calls for finding the cause before trying again. Success appears in claude.ai as **Encryption key configured.**